An MCP server from the Enterprise Admin Console has to satisfy the CORS requirements for connectors to work in the Claude for Microsoft 365 add-in, with the names listed under "Headers" standing in for `headers`. OAuth sign-in adds two conditions: CORS compliance on the authorization server, and the OAuth sign-in requirements on both that server and the MCP server. Admins review these points when a member gets an error from "Connect" or when the "Connectors" menu marks the server "Connection failed".